**Q: My understanding is that the siege sub-agents run on whatever model my Claude Code session uses, and a round's workers all go at once. Correct?**

Correct on both points. The siege skill of the math-proof plugin tells Claude not to pass a `model` to the Agent tool, so the judges and the workers run on the session's own model. For parallelism, it tells Claude to launch a whole wave, the set of workers answering one batch of questions, in one message, which lets those workers run at the same time. One related rule goes with these: the skill says never to run a subagent in the background.